# Forum answer: "How much of my Claude agent's output is thinking, and can I change it?"

> My Python agent on the Claude API uses adaptive thinking with tools. I'd like to know what share of tokens goes to reasoning and how to adjust it.

Two usage fields on each response answer the first part:

```python
output += response.usage.output_tokens
if details := response.usage.output_tokens_details:
    thinking += details.thinking_tokens
```

`output_tokens` is everything the response generated. `thinking_tokens`, nested under `output_tokens_details`, is the reasoning portion. Keep the `if` so the nested value is touched only when the details exist. Here `output` and `thinking` are counters that you reset for each user question and increase after every request.

Don't add the two totals together. Thinking is already included in output, so the share is thinking divided by output. Also remember that generation isn't the last time those tokens matter: the thinking comes back as input on subsequent requests in the conversation.

For a point of reference, Anthropic ran a small stock-lookup agent once on Claude Opus 5.5:

| Question | Output tokens | Thinking tokens | Share |
|---|---|---|---|
| Will MUG-7 sell out before a reorder lands? | 595 | 99 | about 17% |
| MUG-9 follow-up | 733 | 148 | about 20% |

Thinking was well under half of the output on both questions. That table is one run on one model, so measure your own agent.

On the second part, the control for how much Claude thinks is the effort setting. Record both counts for a turn, change effort, ask the same questions again, and compare the output and thinking totals from the two runs.